**Q: I keep seeing Claude cost figures quoted from an "internal agentic-coding benchmark." What does it actually test?**

It is an Anthropic-internal set of 370 repository tasks, used in the Claude Platform guidance on balancing cost and intelligence. Grading comes from the repositories themselves: each repository's own tests decide whether an attempt solved the task. The API figures came from a plain API agent running with an output cap of 128,000 tokens. Keep both conditions in mind when you set your own results for models such as Claude Opus 5.5 or Claude Sonnet 5.5 beside these numbers, because the API scores and costs were measured with that agent and that cap.